Voice call logs from Zoom's contact center are retrieved with the API named List voice call logs. In the list of classic OAuth scopes bundled with the partner-built Zoom plugin for Claude, in anthropics/knowledge-work-plugins, the admin read scope tied to that API has the description "view voice call information" and no other associated API. That scope is `contact_center_voice_call:read:admin`.